`anthropic-version` is an optional string header accepted by Get Spend Limit Increase Request, the beta organization endpoint of the Claude API that retrieves one spend limit increase request. The curl example for this endpoint sets the header to `2026-10-21`:

```bash
curl https://api.anthropic.com/v1/organizations/spend_limit_increase_requests/$SPEND_LIMIT_INCREASE_REQUEST_ID \
    -H 'anthropic-version: 2026-10-21' \
    -H "Authorization: Bearer $ANTHROPIC_API_KEY"
```

Because the header is optional, it is not a required part of the call.